# Quotes before or quotes after: two ways to tie Claude to a document

Language models sometimes hallucinate: they produce text that is factually incorrect or that does not agree with the context supplied. Claude, like the other most advanced models, can do this, and the reliability of an AI-driven solution can suffer as a result. Two prompting techniques counter the problem with direct quotes, and they differ in when the quoting happens.

| | Quotes before | Quotes after |
|---|---|---|
| Order | Extract quotes, then do the task | Generate a response, then find quotes |
| Job of the quote | Grounds the response in the actual text | Supports an individual claim |
| No quote found | Claude states "No relevant quotes found." | Claude must retract the claim |

**Quotes before.** This approach is meant for long documents, those over 20k tokens. The first instruction has Claude extract the exact, word-for-word passages most relevant to the task. The second has it carry out the analysis from those passages alone, referring to each by number. A 40k-token engineering study that needs a risk assessment is a fitting case.

**Quotes after.** Here Claude writes first and then checks its own claims one at a time. A prompt can also ask for a visible trace of each retraction:

```text
After drafting, review each claim. For each claim, find a direct quote
from the documents that supports it. If you can't find a supporting
quote for a claim, remove that claim and mark where it was removed
with empty [] brackets.
```

Neither ordering eliminates hallucinations entirely. Critical information still has to be validated, particularly for high-stakes decisions.